# Decision Guide: Adapting the Examples in the NIH/FDA Protocol Template

The `clinical-trial-protocol` skill in Anthropic's healthcare GitHub repository includes `FDA-Clinical-Protocol-Template.md`, an NIH/FDA template for Phase 2 and 3 drug and device trials. Its Sections 1.2 (Schema, the study diagram) and 1.3 (Schedule of Activities) contain examples that a protocol writer must adapt.

**Which diagram fits the study?** The choices shown are a flow diagram, a process diagram and a timeline diagram, each given for a randomized controlled trial. The nature of the study decides which is more appropriate. Whichever is picked, it is a guide that needs customizing, such as a different method of assignment to study group or added study arms or visits.

**Can the example schedule be copied whole?** The template says to modify it as appropriate. It is a table with visits as columns, procedures as rows and X marks in the cells. Rows cover informed consent, demographics, medical history, randomization, administration of the study intervention, concomitant medication review, physical exam, vital signs, performance status, hematology, serum chemistry, pregnancy test, EKG, adverse event review, imaging, other assessments such as immunology assays or pharmacokinetics, and completion of Case Report Forms (CRFs).

**Does a given procedure belong?** It belongs if it contributes to participant eligibility or to study objectives and endpoints. Anything else should be done sparingly and with consideration, since extra procedures may complicate the study unnecessarily and detract from recruitment.

**How is a row made more specific?** The example uses footnotes. One lists the serum chemistry tests: albumin, alkaline phosphatase, total bilirubin, bicarbonate, BUN, calcium, chloride, creatinine, glucose, LDH, phosphorus, potassium, total protein, AST, ALT and sodium. The other says the pregnancy test is a serum test for women of childbearing potential.